**Q: I run IT for a company on Claude's Enterprise plan, and we have Home. I assume the new bell icon in Organization settings is where our notifications go now. Is that right?**

Not for your organization. Anthropic's Dec 10, 2026 changelog entry for Claude says that Enterprise organizations with Home keep using Home for notifications. The notifications bell is part of the new Organization settings menu for Team and Enterprise plans, where it sits at the top of the page along with search. That menu also groups its pages into collapsible sections. Since your Enterprise organization has Home, Home remains the place for your notifications.